**Monitoring connector use in Claude Science sessions**

Searching tool names finds no connectors (MCP servers) in a Claude Science transcript from the Compliance API, available to Claude Enterprise. The calls are code, such as `host.mcp("<server>", "<tool>", ...)`, and results are visible only if that code printed them. Long code may be cut at 10,000 bytes by default, so request the server maximum:

```bash
curl --fail-with-body -sS \
  "https://api.anthropic.com/v1/compliance/apps/sessions/local/clls_01HxKpLmNoPqRsTuVwXyZaBc/messages?tool_use_input_max_bytes=-1" \
  -H "x-api-key: $ANTHROPIC_COMPLIANCE_ACCESS_KEY" \
  -H "anthropic-version: 2026-10-21"
```

Then match on the code in the `input` string of `tool_use` blocks named `repl`.